In Anthropic's Compliance API, `workspace_spend_limit_deleted` is the activity that records the deletion of a workspace-level API spend limit. It comes back from `GET /v1/compliance/activities` as a `WorkspaceSpendLimitDeleted` object. The optional fields specific to the event are `request_source`, `spend_limit_id`, `tagged_spend_limit_id` and `workspace_id`, and each of them may be null. An `actor` field is part of the object as well.